**`match.claims` in a GitHub Actions federation rule**

`claims` is the key to use inside `match` when creating a workload identity federation rule for GitHub Actions with the Claude Admin API (`client.beta.organization.federation.rules.create` in the Python SDK). It checks individual token claims. Prefer it to `subject_prefix`, because GitHub writes the subject claim (`sub`) in several formats.

```python
match={"audience": "https://api.anthropic.com",
       "claims": {"repository_id": "<repo-id>", "repository_owner_id": "<owner-id>",
                  "ref": "refs/heads/main", "event_name": "push"}},
```

The `audience` entry carries an obligation on the GitHub side: the workflow must request `https://api.anthropic.com` as its audience.